An energy company runs Claude Code through Google Cloud, and Fernando, a platform engineer there, has connected many tools to it. He remembers that the feature for searching among tools had been switched off on that platform, and he asks whether it is back and for which models.

The feature is tool search, and the platform is Google Vertex AI. Claude Code 2.1.221 re-enabled tool search on Vertex AI, with a condition on the model: it applies to Claude 4.5-generation and newer models. Fernando therefore checks two things. His team needs the change that arrived in Claude Code 2.1.221, and the model they run on Vertex AI must be from the Claude 4.5 generation or newer. Older models are outside what that release re-enabled.